**Q: Is Claude for Microsoft 365 blocked for Claude Enterprise customers with a BAA, or can we use it?**

You can use it. Claude for Microsoft 365 is available in Claude Enterprise, but some of its features are in beta and are not covered under Anthropic's Business Associate Agreement (BAA), the agreement that covers Anthropic's HIPAA-ready services. Being able to use a given feature of Claude for Microsoft 365 therefore doesn't mean the BAA applies to it. Administrators who enable Claude for Microsoft 365 are responsible for ensuring their workforce uses it in compliance with applicable legal obligations.